To avoid setting up new storage, an analyst at a cycling team suggests reusing the company's existing S3 bucket for the race-report agent's uploads. That bucket already holds training data, moves old objects to archive storage after a season, and belongs to a different AWS account from the cluster.

It misses three requirements. When self-hosted Claude Managed Agents runs on Kubernetes, the bucket that serves as the file store for the Files API (in preview) must meet these conditions:

- It is private.
- It holds nothing else.
- It has no rules that delete, archive, or lock objects.
- On AWS, it is in the same account as the server's identity.

The fix is a new, private, empty bucket in the server identity's account with no such rules attached. The team then gives the server's workload identity access to it and names it in the server values file.